An AWS role holding only `bedrock:InvokeModel` and `bedrock:InvokeModelWithResponseStream` suits the default Amazon Bedrock API of a self-hosted Claude Managed Agents server, `invoke_model`. It lacks what the Claude in Amazon Bedrock (`bedrock-mantle`) endpoint requires, which is `bedrock-mantle:CreateInference` as a replacement for that pair. A server on the `bedrock` provider uses that endpoint when the value `messages` is given to `inference.api`, whose environment variable is `CMA_INFERENCE__API`.